Will the display code need rewriting? The developer of a Ruby astronomy-club Q&A bot asks this before switching on a Claude API feature that is still in beta. The bot currently streams answers with `client.messages.stream`.

Only the opening call changes. The Anthropic Ruby SDK has a beta streaming method, `client.beta.messages.stream(..., betas: [...])`, where the `betas:` array lists the beta features in use. It has the same helpers as the non-beta method, so code using `text` and `accumulated_message` carries over.

```ruby
stream = client.beta.messages.stream(
  model: :"claude-opus-5-6",
  max_tokens: 64000,
  messages: [{ role: "user", content: "Why does Mars look red?" }],
  betas: betas  # array of the beta features needed
)

stream.text.each { |text| print(text) }
message = stream.accumulated_message
```

As before, `stream.text` is read ahead of `stream.accumulated_message`, since a consumed stream yields no text.